### `A request to AWS timed out` in the Claude Code Bedrock wizard

This shorter timeout message appears on the credential verification step of Claude Code's Bedrock setup wizard:

```text
A request to AWS timed out. Check your network and proxy settings, then try again.
```

It signals that a single request to AWS stalled and hit its own per-request timeout. It is distinct from the longer `Timed out after 60s waiting for AWS` message, which appears on the same step. Neither text is displayed on the wizard's model pin step: when those timeouts happen there, the wizard marks a model as `unreachable`.